**The `Dockerfile` of the Managed Agents TypeScript MCP server**

The `Dockerfile` in `managed-agents/mcp-server-typescript`, the Claude Managed Agents TypeScript MCP server quickstart in anthropics/claude-quickstarts, is for deploying the server's HTTP path. It targets Fly, Railway, Render or Cloud Run. The Docker build installs dependencies from `bun.lock` using the `--frozen-lockfile` flag, and that dependence is the reason the lockfile is committed to the repository.